A journalism student browsing anthropic.com notices entries from a video platform in her browser and guesses that they belong with the optional advertising ones. Anthropic classes them differently: its YouTube cookies on anthropic.com and claude.com are necessary cookies, which provide basic functionality and cannot be refused.

There are seven, and she can identify them by name, purpose and lifespan:

- `__Secure-YEC` and `__Secure-YENID`: security, 13 months
- `__Secure-ROLLOUT_TOKEN` and `VISITOR_PRIVACY_METADATA`: functionality, 6 months
- `__Secure-YNID`: support preferences, 6 months
- `VISITOR_INFO1_LIVE`: listed as "Security Advertising", 6 months
- `YSC`: security, for the session

Two names look nearly alike: `__Secure-YENID` lasts 13 months, while `__Secure-YNID` lasts 6 months. The domains are also worth reading closely, since Anthropic lists claude.com for these cookies, not claude.ai.